A team planning a study may need hypotheses generated against pathway and ontology references, or a scan of competing trials checked against which preclinical models are available. It may also need an experiment or protocol designed, a construct designed, and an assembly strategy worked out for ordering. Anthropic lists all of these as Claude Science use cases, grouped in its product guide under the "Discover and plan" stage of the research lifecycle.